Setting data retention on a project in Google Cloud is not a dependable way to keep zero data retention (ZDR) away from it when you use Claude Models on Google Cloud (Google managed). What matters is whether the project is linked to your company: ZDR can cover all linked projects, even ones that you or Anthropic link after you accept the Platform Zero Data Retention terms. It might also spread to models that your terms never named. Plan for it to be permanent, because you have no way to reverse it there and your account team might not have one either.